**Context editing and compaction types in C#**

An escape-room design assistant runs dozens of tool lookups per session, and a homemade C# routine deletes old results from the history before each Claude request. The developer looked for a built-in replacement in `Anthropic.Models.Messages` and found none.

In the Anthropic C# SDK, the configuration types for context editing and compaction are beta-endpoint types. They come from `Anthropic.Models.Beta.Messages` and go with `client.Beta.Messages.*`. A context-editing setup that clears tool uses looks like this on the beta request:

```csharp
Betas = ["context-management-2025-06-27"],
ContextManagement = new BetaContextManagementConfig
{
    Edits = [new BetaClearToolUses20250919Edit
    {
        Trigger = new BetaInputTokensTrigger(30000),
        Keep = new BetaToolUsesKeep(3),
        ClearAtLeast = new BetaInputTokensClearAtLeast(5000)
    }]
}
```

`Trigger`, `Keep` and `ClearAtLeast` are optional. The value `compact-2026-01-12` is the wrong beta for this edit, since it belongs to compaction's `BetaCompact20260112Edit`.